`read:rbac_groups` and `write:rbac_groups` are the group scopes for an Enterprise Admin API key. The `rbac` in them, as in the endpoint paths, stands for role-based access control: Claude Enterprise groups connect members to custom roles. A group belongs to the parent organization and every organization under it, not to one organization. A key for a single organization can hold these scopes and reaches the groups available to that organization. A key that works across all organizations reaches every group.